Because a message thread on the Claude API holds part of the request fixed, two groups of techniques conflict with it. One group alters a setting mid-conversation: a model router, a top-level change of effort or thinking, or an edit to `system` or `tools`. The other sends a call twice: a hedged request or a client retry. A thread lets later calls send only new messages, and every latency lever in use needs checking against its field rules and unsupported features.